**I remember reading that AirOps doubled its revenue after moving to Anthropic's agent tooling. Is that right?**

The doubling applies to a different number. Anthropic's AirOps case study reports that in the year before it was written, AirOps grew revenue 5x, while internal productivity is what doubled. The result tied directly to tooling is development speed: after AirOps adopted the Claude Agent SDK, a collection of tools for building agents on top of Claude Code, its prototype-to-production timelines shrank from months to weeks. AirOps is a North American software startup that helps marketing teams improve their visibility in AI search.